To check whether a Claude Code terminal session is exporting to the OpenTelemetry collector set in the Enterprise Admin Console, look for a row naming that collector's host. A value beginning with `not sent to` means nothing is being exported. Sessions that don't receive their collector from the console have no such row at all. The row is labeled **Telemetry**, and you see it by running `/status` on v2.1.331 or later.